**Our gateway validates tokens as an OAuth resource server. Which token does Claude Desktop send, and can I change it?**

By default, Claude Desktop on third-party (3P) sends the ID token, whose audience (`aud`) is the `clientId`. In the `inferenceGatewayOidc` object, `bearerTokenType` accepts `id_token` (the default) or `access_token`. A gateway, proxy or server that validates as an OAuth resource server needs `access_token`, and it must be the token's audience.

In access-token mode, add the server's API scope to `scopes`. With Entra ID, the scopes decide the audience:

```json
{
  "inferenceGatewayOidc": {
    "clientId": "<client-id>",
    "issuer": "https://login.microsoftonline.com/{tenant-id}/v2.0",
    "bearerTokenType": "access_token",
    "scopes": "api://<server-app-id>/.default"
  }
}
```

`inferenceGatewayOidc` is deprecated in favor of `inferenceIdpOidc` but keeps working.